**How to Load Several Plugin Settings and Update a Counter in Bash**

A `.claude/plugin-name.local.md` file is a markdown document that opens with YAML frontmatter, a set of string, numeric, boolean or list fields between `---` lines. The markdown body that follows can be extracted separately and used for prompts, documentation or additional context. These steps apply the parsing guide in the plugin-settings skill of the plugin-dev toolkit, found in Anthropic's claude-plugins-official GitHub repository.

**Step 1.** Point `FILE` at the settings file and capture its frontmatter.

```bash
FILE=".claude/my-plugin.local.md"
FRONTMATTER=$(sed -n '/^---$/,/^---$/{ /^---$/d; p; }' "$FILE")
```

**Step 2.** Load the fields in a single pass. Feed the frontmatter to a `while` loop through `<<<`, let `IFS=': '` separate each key from its value, strip any surrounding double quotes with sed, and route each key to a variable with `case`.

```bash
while IFS=': ' read -r key value; do
  value=$(echo "$value" | sed 's/^"\(.*\)"$/\1/')

  case "$key" in
    enabled)
      ENABLED="$value"
      ;;
    mode)
      MODE="$value"
      ;;
    max_size)
      MAX_SIZE="$value"
      ;;
  esac
done <<< "$FRONTMATTER"
```

**Step 3.** To advance an iteration counter kept in the file, fetch the `iteration:` field with grep and sed, then compute the next number with shell arithmetic.

```bash
CURRENT=$(echo "$FRONTMATTER" | grep '^iteration:' | sed 's/iteration: *//')
NEXT=$((CURRENT + 1))
```

**Step 4.** Rewrite that one line into a temp file and move the temp file over the original.

```bash
TEMP_FILE="${FILE}.tmp.$$"
sed "s/^iteration: .*/iteration: $NEXT/" "$FILE" > "$TEMP_FILE"
mv "$TEMP_FILE" "$FILE"
```